**Live preview of a long tool argument**

*My tool takes a full article draft as a parameter, and I'd like users to watch it being written. Is streaming the Claude API request enough for that?*

Not by itself; the tool needs `eager_input_streaming: true`. Without that flag, the Claude API buffers each tool-input parameter, and `input_json_delta`, which carries the tool's input in the stream, arrives in one burst at the end. With the flag, the input streams as it is generated.

Using the beta `betaZodTool` helper in the TypeScript SDK, `@anthropic-ai/sdk` 0.136.0 or later:

```typescript
const saveDraft = betaZodTool({
  name: "save_draft",
  description: "Save an article draft",
  inputSchema: z.object({ body: z.string() }),
  run: async ({ body }) => `Saved ${body.length} characters`,
  eager_input_streaming: true,
});
```

Before 0.136.0, spread it instead: `{ ...betaZodTool({...}), eager_input_streaming: true }`. Pass the tool to the tool runner with `stream: true`.